To check that a newly linked architecture firm is the one being charged, a support engineer at a specification-writing startup plans a quick test from her terminal with the `ant` CLI. Her shell profile has exported the startup's API key for years.

That leftover key would spoil the test. With Linked billing, part of the Claude Platform OAuth beta, the firm has an OAuth access token that bills only the firm, and `ant` picks it up from `ANTHROPIC_AUTH_TOKEN`. If `ANTHROPIC_API_KEY` is also present, the CLI sends the key instead, and Anthropic can bill the startup. So she clears one variable and sets the other before running the command:

```bash
unset ANTHROPIC_API_KEY
export ANTHROPIC_AUTH_TOKEN="$CUSTOMER_ACCESS_TOKEN"
```

An Anthropic SDK client that reads its token from `ANTHROPIC_AUTH_TOKEN` behaves the same way, so the key has to be unset there too.